**Q: My charts are done. What has to be true before the initiating-coverage skill moves on to writing the report?**

The initiating-coverage skill, part of the equity-research plugin in Anthropic's anthropics/financial-services repository, has a checklist between Task 4 (Chart Generation) and Task 5 (Report Assembly). At least 25 chart files must exist, and each must open and display correctly. They must be saved at 300 DPI, which the skill calls print quality, and named by the convention `chart_##_description.png`, as in `chart_01_description.png`. All the charts go into a zip file, and a chart index must list every file with its category. The checklist also confirms that the four mandatory charts (chart_03, chart_04, chart_28 and chart_32) are in the set.